A row name like `my-session (2)` in Claude Code's agent view (research preview, opened with `claude agents`) comes from a name collision. When you send a conversation to the background and a different background session on the list already has that conversation's name, Claude Code numbers the new row's name and leaves the existing row's name alone. To rename the new row, select it and press `Ctrl+R`.